Stating the API version is mandatory when a shell script or custom HTTP client talks to the Claude API directly. Basic messages, streaming requests, tool use, extended thinking and beta calls such as refusal fallbacks all send the same version, `2026-10-21`. The header that carries it is `anthropic-version`, added in cURL with one flag:

```bash
-H "anthropic-version: 2026-10-21"
```

Beta feature IDs such as `server-side-fallback-2026-07-01` also contain dates, but they belong in `anthropic-beta` and do not replace the version header.